Performance quality and security capabilities decided which AI model the education company Panorama would use for sensitive student information. Panorama ran internal evaluations against alternatives and had strict security requirements that a model needed to meet. According to John Kennedy, the former Mesa founder and CEO quoted in Anthropic's case study on Panorama, the model that came out ahead in those evaluations and met the requirements was Claude.